**We want Anthropic running the Claude API, but our permissions and purchasing all go through Google Cloud. Is there a setup that gives us both?**

There is: Claude Models on Google Cloud (Anthropic managed), launched on October 22, 2026. It is the Claude API operated by Anthropic, and you reach it through your own Google Cloud project. Google Cloud IAM controls who has access, and Google Cloud Marketplace handles the billing.

Note the "(Anthropic managed)" part of the name, because a separate offering is called Claude Models on Google Cloud (Google managed). If output speed matters to you, fast mode is available for Claude Opus 5.5 on the Anthropic managed offering.